**A timestamp 15 seconds earlier than issuance**

Decode an agent token after upgrading self-hosted Claude Managed Agents from 0.17.0 or earlier and you'll see an added time claim that falls 15 seconds ahead of `iat`. A lifetime cap in your verifying service should ignore that earlier value and measure from `iat`. Hold off on making the added claim mandatory until you've ruled out rolling back, since tokens from the old release lack it. The claim is `nbf`.